Each setup token that you got for replacing a setup-created certificate authority (CA) on a Claude Enterprise MCP tunnel stays with you until testing the tunnel with a tool call passes. After that, have an Owner (Owner or Primary Owner) revoke every one of them under **Setup tokens** on the tunnel's page, skipping any that is already revoked. On Helm, finish by deleting any `tunnel-setup` Secret.